**Checking what an uploaded Plugin version contains**

To see what went into a newly uploaded Plugin version, an administrator can read the response from Create Plugin Version in the Claude API's Plugins API (Claude Enterprise only; not Claude Console organizations or those with HIPAA readiness enabled). One sample response lists an entry with `name` set to `review-pr`, `type` set to `skill`, and a `description`:

```json
{"description": "description", "name": "review-pr", "type": "skill"}
```

Entries like this sit in the PluginVersion object's `components` array. Code that reads it should allow for null, which is returned when the contents are not enumerated.